**A server label with a colon in it**

A developer connects a game studio's bug-triage bot to several tool servers through the MCP connector, the Claude API feature for using MCP servers. Out of habit he named one server after an address, `localhost:8080`. Claude Sonnet 5.5 accepted the name. Claude Sonnet 5.6 answers with a 400 error.

With the MCP connector, Claude Sonnet 5.6 rejects some server names that Claude Sonnet 5.5 accepts. The name `localhost:8080` fails because it contains a colon.

Short names made of ASCII letters, digits, hyphens and underscores need no change, so his servers called `bug-tracker` and `build_logs` stay as they are. He renames the failing one to `crash-reports`. Any name that falls outside that pattern should be tested against Claude Sonnet 5.6, and the server renamed if the API rejects it.